**My schema limits how long a summary string can be. Since Claude's output is schema-constrained, I can delete my own length check, right?**

Keep the check. The Claude API doesn't enforce string lengths in structured outputs, and some nonstandard JSON Schema keywords go unenforced as well. A response to a request with `output_config.format` can therefore contain a summary longer than your limit, and your application code has to verify the length itself.

This also holds for strict tool use, the other structured outputs feature, which you enable with `strict: true` on a tool to get schema validation of tool names and inputs. If a strict tool's input has a string length limit or relies on one of those nonstandard keywords, test the value in your code before acting on it.